The robot analogy helps an author choose the degree of freedom, or level of specificity, for an Agent Skill. Claude is pictured as a robot exploring a path. On a narrow bridge with cliffs on both sides there is only one safe way forward, so the Skill gives specific guardrails and exact instructions (low freedom), as with database migrations that must run in exact sequence. In an open field with no hazards, the Skill gives general direction and trusts Claude to find the best route (high freedom), as with code reviews.